**Q: The Remote Control banner vanished from Claude Code in VS Code. Was the feature removed?**

It wasn't removed. In Claude Code 2.1.251, the VS Code extension's Remote Control banner became a footer pill. The pill is shown while Remote Control is on or has failed, and it opens the session on claude.ai/code.

To turn Remote Control on or off, use this command:

```
/remote-control
```

Those two states, on and failed, are when the pill is displayed. If you want it to show, turn Remote Control on with `/remote-control` and look in the footer instead of where the banner used to be.